Telling a broken customer-managed encryption key from a passing outage in the Compliance API requires watching failures over time. A single response from the messages endpoint for local sessions (sessions on users' machines) looks the same in both situations, and content blocked by an unusable key is never labeled `not_captured`. A client that tracks errors per organization can notice when one organization fails repeatedly. That repetition is the sole evidence of a key problem behind the 503 "Captured content is temporarily unavailable. Try again shortly."